`DCAppAttestService` is the Apple API that attests the device during App Attest authentication in Claude for Foundation Models, a beta Swift package. It forms the middle step of a flow that runs when an app first uses Claude on a device: the app asks Anthropic for a challenge, attests the device, and trades the verified attestation for an access token. The package performs all of this on its own and fetches fresh tokens as old ones expire, leaving you no attestation code to write.